**Batch processing is half price, so that has to be the biggest no-downside saving on the Claude Platform, right?**

Prompt caching holds that spot. Anthropic's guide to optimizing for cost and intelligence calls it the largest "free win", its term for a lever that reduces spend while leaving quality alone, and in Anthropic's measurements it was usually the largest lever overall. Batch processing is also a free win at 50% off, but only for work that can wait up to 24 hours.

In one Anthropic test on Claude Sonnet 5, a 20-issue triage job cost $3.36 a run with caching off and $0.57 with prompt caching on. Your savings will vary, partly because cache read prices differ by model.